**Which secret managers can self-hosted Claude Managed Agents use for vault credentials, and what's the switch?**

The switch is `secret_store.type` in the settings file, whose environment variable is `CMA_SECRET_STORE__TYPE`. It takes one of four values:

- `aws_secrets_manager`
- `gcp_secret_manager`
- `azure_key_vault`
- `hashicorp_vault`

The chosen manager then holds the server's vault credentials. There is no default value. If you leave the setting out, vault credentials remain in the server's database.

Choosing a type makes `secret_store.prefix` required too, which is the start of the name of every secret the server creates. Each manager also has its own required settings, such as `secret_store.region` for AWS or `secret_store.address` plus one login method for HashiCorp Vault.